**Q: What is Booz Allen's view on the U.S. government using AI cyber models?**

Brad Medairy, president of national cybersecurity at Booz Allen, gave it in Anthropic's November 30, 2026 announcement of Claude Mythos 5.2 in AWS GovCloud (US). "To ensure U.S. advantage against adversaries, it's critical that the government can use cyber models to proactively harden against rapidly evolving threats," he said. He added: "Our research shows that vulnerability discovery remains a clear U.S. advantage over other global models — an important differentiator to maintain." Booz Allen had taken part in Anthropic's earlier limited-access program, where it used Claude Mythos Preview.